Gustavo keeps the books for a family toy store. The owner wants to start asking Claude about the store's Bling records, and Gustavo has two practical questions: how does a person sign in, and which system holds the numbers that count afterward?

The listing for Bling MCP, the Claude marketplace plugin that connects a Bling ERP account to Claude, answers both under Security & Governance. It states that ERP data, the store's business records, remains secure "with Bling as your single source of truth." Bling therefore stays the authoritative place for the figures Gustavo works from.

On signing in, the listing says that authentication requires direct OAuth login. According to the listing, this login strictly respects the user's existing permissions and LGPD privacy standards, so the permissions that the owner already has are the ones that apply.